**Q: My understanding is that Claude Code usage gets picked up by Claude Enterprise project tags automatically, same as chat. Is that correct?**

No, Claude Code needs an extra step. Project tags, the Claude Enterprise beta announced on November 6, 2026, for grouping project spend by charge code or client-matter number, cover chat and Cowork in a project. Claude Code is covered when it runs in the terminal or on desktop, but only once you add your project ID to `settings.json` as `attributionProject`. Until that project ID is in place, the condition for coverage isn't met. The setting also doesn't extend to every form of the tool: Anthropic lists Claude Code on the web among the products that project tags don't cover.